**New to tool use here. Tool results go back as user messages, so does returning one wipe Claude Haiku 4.5's thinking in the middle of a task?**

It doesn't. On the Claude API, Claude Haiku 4.5 by default keeps only the thinking from the turn in progress, and a user message carrying a `tool_result` is still part of that turn. The thinking blocks from that turn survive it. They use the context window and are billed as input, though they don't count toward `max_tokens` on the later request. The trigger for stripping is a user message that isn't a tool result, such as a person's next text question. That message removes all the earlier thinking blocks.